A data lead at a growth fund sees two ways to pull funding data, a quick overview and a round-by-round listing, and asks which should feed the weekly slide. Rule 3 of the funding-digest skill in the S&P Global plugin (Anthropic's anthropics/financial-services repository) chooses the detailed one: `get_rounds_of_funding_from_identifiers` is always the primary data source, not `get_funding_summary_from_identifiers`.

The skill's reason is reliability. The summary tool is faster, but it can return errors or incomplete data even when detailed rounds exist. It is acceptable only for quick aggregate checks, namely total raised and round count. If those results seem low, they should be verified against the rounds tool. So when the summary reports a smaller total than the data lead expects, the detailed rounds are what to check.